**Where to tell Claude for Desktop about an MCP server**

Making a Model Context Protocol (MCP) server available in Claude for Desktop means editing one JSON file, and creating it if it is missing. Windows keeps it under `$env:AppData\Claude\`, Linux under `~/.config/Claude/`, and macOS under `~/Library/Application Support/Claude/`. On all three systems its name is `claude_desktop_config.json`. With VS Code installed, these commands open it.

```bash
# macOS
code ~/Library/Application\ Support/Claude/claude_desktop_config.json

# Linux
code ~/.config/Claude/claude_desktop_config.json
```

```powershell
# Windows
code $env:AppData\Claude\claude_desktop_config.json
```